**Honest newcomer question: why would we host Sealed Safety Data at all? What is it for, and can we at least look inside?**

Its purpose is automated safety monitoring, and no, your team can't look inside. Sealed Safety Data is one of three data categories in Enterprise Frontier Safeguards (EFS), which is in beta. It consists of prompts, responses, and model reasoning, encrypted in Anthropic's format. EFS requires customer-owned storage for it, so it lives in a bucket in your own cloud account. Owning that bucket doesn't make the contents readable to you. For text your team can read, EFS has a separate category called Transcripts, which are readable copies of prompts and responses.